**Q: I read the hillclimb v2 schema, saw that `metrics` is required, and figured I must rewrite my run files to match it before the built-in adapter accepts them. True?**

That's a misreading. The hillclimb v2 schema describes what the adapter produces, the `state.json` handed to the renderer. It isn't a list of demands on your input files.

The built-in `adapter.load()` tolerates variation on disk. In `results.jsonl`, the case id can appear under any of three spellings: `prompt_id`, `id` or `case_id`. If `_state.json` leaves out `metrics`, the adapter infers them from the union of the `grade` keys. The output still gets its required `metrics` array even though you never declared one.